`showSpam=true` is a boolean filter in a TRES Finance ledger URL that the tres-ledger-link skill ties to the `activities` filter. The skill, part of the TRES Finance plugin for Claude Code, instructs Claude to add `showSpam=true` whenever `activities` includes `SPAM`. The stated reason is that the link should be self-contained. In its example for Ethereum spam transactions, the two appear together:

```
&platforms=ethereum&activities=SPAM&showSpam=true
```